An investigator seconded to a regional task force is preparing to email Anthropic for records connected to a Claude account. His draft opens with "on behalf of the task force" and never says which official body stands behind the request.

A law enforcement request to Anthropic should include the name of the court, department, authority or agency making it. The investigator therefore adds a line with the name of the requesting body, alongside the other items Anthropic asks for, such as the agency's address, a contact person and a description of the legal inquiry. He may send the request because he is authorized to gather evidence in connection with an official investigation, which is Anthropic's condition for this route. Anthropic PBC discloses account records solely in accordance with its Terms of Service and applicable law.